**When an identity provider rejects `offline_access` for Claude Desktop on 3P**

Some identity providers refuse the `offline_access` scope that Claude Desktop on 3P asks for during Workforce Identity sign-in to Google Cloud's Agent Platform. A public PingFederate client lacking the Refresh Token grant type is an example. An administrator can work around the refusal but should expect more prompts: the app receives no refresh token, so silent renewal is impossible and people must log in again at each expiry of the ID token, usually about every hour. The workaround is to put `true` in the `omitOfflineAccess` field of `inferenceVertexWorkforceOidc`.